**I'm new to Zoom's developer products. Where does Scribe fit, and why do I keep running into other products when I look for transcription?**

Scribe, Zoom's file/storage transcription service, sits under Zoom `AI Services`, according to the Scribe skill in the partner-built Zoom plugin for Claude. The skill warns that related Zoom products may point users in other directions. RTMS is offered for live meeting streams. Meeting SDK Linux bots are offered for visible in-meeting capture. AI Companion and the REST APIs are offered for summaries and transcripts that Zoom itself generates. The skill also mentions blog or marketing material that frames Scribe inside broader speech/insights workflows. It groups all of this under the name product positioning drift.